Reviewing a summary of his company's crypto activity, a finance manager named Graham looks for a separate list of the system's automatic categories and can't find one. STAKING REWARDS appears mixed in with labels his team invented, and he suspects an error.

The layout is intentional. The `tres-erp-rule-suggestions` skill, part of the TRES Finance plugin for Claude Code, tells Claude to fetch system-assigned classification activities and user-assigned custom activity labels and merge them into a single "TAGS" section. Its instruction reads: "Never present classification activities separately — they ARE tags." Both kinds are equivalent for the rule engine's `tags` filters, and custom labels override classification where both exist. In `transaction_profile.txt` Graham should see one block in this shape:

```
TAGS (N unique):
  TAG_NAME: X txs
```